Migrating to Claude Fable 5.2 includes reviewing prompts and harnesses designed for earlier models. In Anthropic's testing, some older instructions and interventions made things more expensive, some produced side effects, and some stopped having any effect. Standing instructions to delegate are one item on the checklist. These lines can live in system prompts, skills, and agent files, so read all three before the move. If testing shows Claude Fable 5.2 delegating too much, remove the lines you no longer need.